**Keeping the cost of a Claude moderation request down**

When cost matters for content moderation, a smaller Claude model is a good fit. Anthropic's Python example that checks one message against defined unsafe categories picks Haiku for that reason. It caps the reply, a short JSON verdict, at 200 tokens and sends the entire assessment prompt as one user turn through the SDK's `client`:

```python
response = client.messages.create(
    model="claude-haiku-4-5-20251001",  # Using the Haiku model for lower costs
    max_tokens=200,
    messages=[{"role": "user", "content": assessment_prompt}],
)
```

This request appears in the function `moderate_message_with_definitions`, and the exact model ID is `claude-haiku-4-5-20251001`.